Consider a job with two graded steps in Claude Managed Agents (beta): first a DCF model in .xlsx, then a written summary of it, each scored against its own rubric. A session cannot pursue both at once, because it handles a single outcome at a time. The client lets the first outcome finish, watches for its terminal `span.outcome_evaluation_end` event, and then starts the second step in the same session, which still holds the history of the first. Chaining is done with another `user.define_outcome` event.